Paperwork for Italian building projects can be prepared in Claude in the style and format of the party that issues each document, according to the marketplace listing of a plugin built for that job. The plugin is Plintify, found among the plugins in the Claude marketplace on claude.com, and it presents itself as bringing the trade of Italian construction documentation (documentazione edile italiana) to Claude.